`crm-manage` is a skill in the Windsor.ai for CRM & Pipeline plugin for Claude that makes confirmed changes in HubSpot, Salesforce, Pipedrive and GoHighLevel through Windsor.ai. Its actions include creating and updating HubSpot contacts and deals, creating companies, tasks and notes, and upserting contacts, which means updating a contact that exists or creating one that does not.